# A conversation about a booking assistant and a research agent

Two engineers discuss turning on programmatic tool calling, the Claude API feature that lets Claude call tools from a script in the code execution container (version `code_execution_20260120` or later).

**Mara:** Anthropic's internal evaluations on a production Claude model showed billed input tokens dropping roughly 38 percent on a 75-tool project-management agent benchmark, with the same task accuracy. I want that for our booking assistant.

**Devi:** How many calls does it make per turn?

**Mara:** One, sometimes two. It finds a reservation, Claude thinks about it, and then the traveler confirms the change.

**Devi:** That resembles τ²-bench, which covers airline, retail and telecom tasks with one or two sequential calls per turn. In the same evaluations, scores there stayed flat and cost rose roughly 8 percent.

**Mara:** Why would it cost more?

**Devi:** When each call depends on Claude's reasoning about the last result, the script cannot skip the model round trip. Tools that need immediate user feedback between calls are a weak fit as well. And with a few small responses, container and script overhead can exceed the savings, especially on the first turn.

**Mara:** We define 14 tools, though. Requests with 10 to 49 tool definitions typically save 20 to 40 percent in production traffic.

**Devi:** Typically, yes, but actual savings vary with workload shape, and ours is sequential. The research agent is the stronger candidate. Agentic search and retrieval made up mostly of iterative queries and result filtering is a strong fit.

**Mara:** What about the nightly job that looks up 20 records?

**Devi:** Also strong. It fans out across many items, and its large results can be filtered, aggregated or summarized in code before they reach Claude's context.